An office manager tracking her firm's software spending recalled a free Claude balance from July 2026 and asked whether another would arrive for the newer models. That balance was a one-time credit. Eligible Pro subscribers and eligible standard seats on Team plans qualified for it when Claude Fable 5 moved to usage credits, the pay-as-you-go way to pay for usage beyond what a plan includes, in July 2026.

She shouldn't budget for a repeat. The credit was tied to the Fable 5 change only, and Claude Fable 5.2 and Fable 5.1 have no equivalent one-time credit. Standard seats on seat-based Enterprise plans don't qualify for the Fable 5 promotional credit at all.